**Q: Does Bristol Myers Squibb have plans to let Claude run whole tasks by itself? What would that look like?**

Bristol Myers Squibb (BMS) was considering it, with a person still involved. According to Anthropic's case study, BMS was weighing how it might apply Claude's most powerful available models to autonomous task work with a human in the loop. An employee could hand Claude a task, such as resolving an HR or IT request that spans several systems, or connecting lab notebooks and past studies to find new avenues for drug discovery. Claude would then reason through which internal systems to use and how to structure the work, drawing on BMS's library of MCP integrations.